The example `tests.json` state file for a multi-session Claude task contains a `tests` array followed by summary counts. Each object in the array has an `id`, a `name` and a `status`, and the statuses shown are `passing`, `failing` and `not_started`. The top-level fields `total`, `passing`, `failing` and `not_started` give the overall numbers, here 200, 150, 25 and 25.

```json
{
  "tests": [
    { "id": 1, "name": "authentication_flow", "status": "passing" },
    { "id": 2, "name": "user_management", "status": "failing" },
    { "id": 3, "name": "api_endpoints", "status": "not_started" }
  ],
  "total": 200,
  "passing": 150,
  "failing": 25,
  "not_started": 25
}
```